Interview, review, approve, schedule: those four steps make up what a user does to get thought leadership content out through one Claude-based platform. The interview is short, and the review covers the drafts that follow from it. Anthropic's case study describes this simplicity as a deliberate choice in the user experience of Pressmaster, the startup that built the platform.